**Where do custom Claude Approvals classifiers actually run? Our org requires self-hosted compute.**

They run on Anthropic's side. In Claude Approvals, which is in public beta for organizations on Team and Enterprise plans, a custom classifier is one you define in `.claude/classifiers/<name>/` and name in a rule as `repo/<name>`. Each run of it is a Claude Code cloud session on Anthropic's infrastructure.

With a self-hosted compute requirement in place, you won't get that run's answer. A rule condition that names the `repo/` classifier reads `error` in its place. Plan your rules around that value: an override that needs the missing answer leaves the rule's own `verdict` standing, while a rule's own `if` that needs it fails the **Claude Approvals** check.